**Timeline: Enterprise Frontier Safeguards, from announcement to rollout**

Enterprise Frontier Safeguards (EFS) is an Anthropic offering for eligible enterprises. Anthropic's announcement of it described three stages, two of which still lay ahead, in whole or in part, when the announcement was published.

**September 1, 2026: the announcement.** On this date the Claude changelog carried Anthropic's entry on EFS. It said that eligible enterprises could now ask for access, ahead of the rollout itself.

**Until EFS is ready: the interim period.** Anthropic named an arrangement to cover the wait. Eligible customers get zero data retention on two models, Claude Fable 5 and Claude Fable 5.1. The announcement tied this arrangement to the readiness of EFS with the words "Until EFS is ready."

**Later in fall 2026: the rollout starts.** Anthropic wrote on September 1 that EFS "starts rolling out later this fall." The phrase gives a season and marks the beginning of the rollout. Once EFS is ready, according to Anthropic, its data will be kept in cloud infrastructure under the customer's control. The entry addressed customers directly on this point, saying that EFS "will store data in cloud infrastructure you control."